The Floot plugin, which builds and hosts apps from Claude, is not limited to web apps. According to Floot's Claude marketplace listing, an app built with it can also be shipped as an iOS and Android app. The listing names two stores as destinations for those mobile versions: the App Store and Google Play.